A law school clinic supervisor finds that a colleague has written a useful checklist, and she wants to pass it along to Anthropic's Claude for Legal project. She did not write it, and section 5 of the project's Individual Contributor License Agreement v2.2 has her represent that each of her Contributions is her original creation.

Section 7 (Third-Party Work) of that agreement provides a route. A contributor may submit work that is not their original creation to Anthropic, PBC, separately from any Contribution. The supervisor would send the checklist apart from her own work and identify the complete details of its source. She would also give the complete details of any license or other restriction of which she is personally aware, including, but not limited to, related patents, trademarks, and license agreements. Finally, she would conspicuously mark it as submitted on behalf of a third party.